**Q: I wrote a delegate class for the Zoom Video SDK on Windows and only overrode the few callbacks I care about. I can skip the rest, can't I? I'm seeing `error C2259: 'MyDelegate': cannot instantiate abstract class`.**

Skipping them is what causes the error. The Zoom plugin's Build Errors Guide, in Anthropic's knowledge-work-plugins repository, explains that C2259 appears when your delegate class has not implemented all pure virtual methods. A class derived from `IZoomVideoSDKDelegate`, the SDK's callback interface, must implement all 80+ of its methods, and the unused ones need empty bodies:

```cpp
class MyDelegate : public IZoomVideoSDKDelegate {
public:
    // Implement all methods, even if empty
    void onSessionJoin() override { /* your code */ }
    void onSessionLeave() override {}
    void onError(ZoomVideoSDKErrors, int) override {}
    void onUserJoin(IZoomVideoSDKUserHelper*, IVideoSDKVector<IZoomVideoSDKUser*>*) override {}
    // ... all 80+ methods
};
```